# Code review: a multi-user PDF summarizer on the Python Agent SDK

The service lets several users have Claude read PDF reports and write summaries to disk. The pull request creates its options with defaults, and after a `CLIJSONDecodeError` it drops the `ClaudeSDKClient` and retries with `continue_conversation=True`.

```python
options = ClaudeAgentOptions()
```

**Comment 1: the default buffer is too small for this workload.** `max_buffer_size` limits the length of one message from Claude Code. A Read of a whole PDF returns the file's base64 twice, so a PDF of about 393 KB or more can already reach the default. Screenshots from Read or an MCP tool are doubled in the same way. Suggested change:

```python
options = ClaudeAgentOptions(max_buffer_size=64 * 1024 * 1024)
```

That handles screenshots and whole PDFs up to Read's 20 MB limit. Should the error return, on an Edit of a very large file for instance, go higher.

**Comment 2: call `disconnect()`.** The client stops receiving messages after this error, but Claude Code keeps running and can still change things. Abandoning the client leaves that running. The retry also should not assume a clean state: earlier tool changes remain, possibly including one from the call whose message was too long.

**Comment 3: `continue_conversation=True` does not fit here.** It resumes the most recent session in the working directory, and it is meant for apps that run one conversation at a time and did not keep the ID. This app has several users. Store each user's `data["session_id"]` from the init `SystemMessage`, set `resume` to it on the retry, and open a new session for any user whose ID is missing.